Scores for a hotel's Claude-powered review-reply drafter show up for both test runs, yet the part of the report meant to explain the difference between them is blank. The developer searches the build output for a failure and finds nothing.

There is no failure to find. In the claude-api skill's eval report, the Harness Changes panel shows what was edited in a variant (one tested version of the app) other than `baseline`. The report builder raises no error when that variant's change files are missing; the panel just comes out empty.

The fix is to add these to the variant directory, such as `v1/`:

- `change.md`: what changed and why
- `change.patch`: a unified diff of the edited harness files, cut against the real source paths
- `<name>.before.<ext>` and `<name>.<ext>`: a before/after snapshot pair for each edited file